**The numbers behind certificates for a Claude Enterprise MCP tunnel**

When you bring your own certificates to an MCP tunnel in Claude Enterprise, a few figures decide whether they qualify. Some govern the certificate authority (CA), some govern a server certificate that you issue yourself, and some hold only under one certificate option.

| Figure | What it limits | Where it applies |
| --- | --- | --- |
| 8 kB | Largest CA file | Any CA you provide |
| 1 | PEM-encoded certificates in that file | Any CA you provide |
| SHA-256 | Weakest allowed signature | The CA and a server certificate you issue |
| More than 90 days | Remaining CA validity | **Your own CA** option only |
| 2,048 bits | Smallest RSA key | CA key under **Your own server certificate**; key of a server certificate you issue |
| P-256, P-384, P-521 | Named curves for ECDSA | CA key and server certificate key |

The 90-day figure is the one most often applied too widely. Every CA must be within its validity period, but only the **Your own CA** option demands that more than 90 days be left. A CA with 60 days remaining meets the validity rule under **Your own server certificate** and fails it under **Your own CA**. A server certificate that you issue must simply be within its validity period.

The RSA figure matters only where RSA is allowed. Under **Your own server certificate**, the CA key may be ECDSA or RSA of at least 2,048 bits. A server certificate that you issue has the same two choices, so RSA at 1,024 bits fails and RSA at 3,072 bits passes. Whenever either key is ECDSA, the curve must be one of the three named ones.